**Is `egress.clusterCIDRs` in the `cma-sandboxes` values file an allowlist? I was about to add the addresses that my agents need.**

It works the other way around. In this Helm chart for Claude Managed Agents (beta), `egress.clusterCIDRs` names addresses of yours that sandboxes must not reach. The typical entry is your cluster's Kubernetes API endpoint in CIDR form:

```yaml
egress:
  clusterCIDRs:
    - 203.0.113.10/32
  cmaServer:
    public: true
```

Private address ranges don't need an entry, since the chart blocks them already. In some cases `egress.clusterIsPrivate: true` is used in place of the list, and the chart's install guide says when. The neighboring setting, `egress.cmaServer.public: true`, tells the chart that the Claude API has a public address.